A key with `read:org_audit` can call every `GET` endpoint of the Plugins API for Claude Enterprise organizations, archive downloads included, and also the read endpoints of User management and the Compliance API. The scope is read-only and meant for security-audit integrations. It allows no write. It also excludes marketplace validation, the check of marketplace content before connecting it, which is where it is narrower than `read:plugins`.